Midway through upgrading a meeting-notes product to Claude API version `2026-10-21`, a team learns that the company may move from Microsoft Foundry to Google Cloud. The lead asks whether the new version exists there or whether the upgrade work would be wasted.

The version launched on both. `2026-10-21` became available on:

- the Claude API
- Claude Platform on AWS
- Claude Models on Google Cloud (Anthropic managed)
- Claude Models on Google Cloud (Google managed)
- Microsoft Foundry
- Amazon Bedrock, for Claude 4.7 and later models

Either Google Cloud option offers the version, so the team can carry on. The entry with a model condition is Amazon Bedrock: had the company chosen it with a Claude model earlier than 4.7, `2026-10-21` would not be available for that model.